Noor, a financial analyst, has a Jupyter notebook in VS Code whose kernel holds tables that took an hour to load. She would like Claude to test ideas in it, but she fears code running unseen and overwriting her variables, so she keeps the notebook closed while Claude works.

She can leave it open. The Claude Code CLI runs notebook code through the `mcp__ide__executeCode` tool of the VS Code extension's `ide` MCP server, and that tool can't run anything silently. On each call, the code first appears as a new cell at the end of the active notebook. A VS Code Quick Pick menu then asks her to select **Execute** or **Cancel**.

Noor reads the new cell before she chooses. If she cancels or presses `Esc`, nothing runs. The question comes up on every call, not only the first.